**Q: Do I have to learn a whole new set of method names to set the model, token limit and prompt on a Claude batch item in Java?**

You don't. In the Anthropic Java SDK, a Message Batches API request describes its message with `BatchCreateParams.Request.Params`, and that class's builder offers the same methods as the `MessageCreateParams` builder used for regular Messages API calls: `.model()`, `.maxTokens()`, `.addUserMessage()` and `.addTool()`. Only the start of the chain changes.

```java
BatchCreateParams.Request.Params params = BatchCreateParams.Request.Params.builder()
    .model("claude-opus-5-6")
    .maxTokens(16000L)
    .addUserMessage("Summarize climate change impacts")
    .build();
```

Matching methods don't make the two types interchangeable, since a batch request's `.params(...)` accepts only `BatchCreateParams.Request.Params`. Also, a batch request can't set `stream`, `speed`, `fallbacks` or `max_tokens: 0`, even where the builder has the method.